**Reference entry: `status.type` and `status.reason` in a Safety Case file**

A Safety Case is a request from Anthropic, under Enterprise Frontier Safeguards (in beta), for your team to investigate a set of messages. Anthropic stores each one as a JSON file under `review-cases/` in your Case bucket, the bucket you select under **Safety Case and Transcript storage**. Your team answers by writing a response file under `review-responses/`. The outcome shows up in two fields of the Safety Case file.

**`status.type`.** Once Anthropic has read a valid response, it rewrites the Safety Case file and sets this field to `closed`. The change appears in Anthropic's file under `review-cases/`, so that is the file to read again after responding.

**`status.reason`.** On a closed Safety Case, this field can supply the receipt. An excerpt of a confirmed file looks like this:

```json
{
  "status": {
    "type": "closed",
    "reason": { "type": "responded" }
  }
}
```

| What the closed file shows | What it means |
| --- | --- |
| `status.reason.type` is `responded` | Anthropic has received your response. |
| `status.reason` is `null` | The file doesn't settle the question. Anthropic may well have your response. |

Code that reads the file should test `status.reason` for `null` before it looks for `type` inside it, and it should label that outcome as unconfirmed rather than as failed.

To resolve a `null` on Claude Platform, read the same Safety Case through the Safety Cases API. Unlike the file in the bucket, the API always gives a reason.